"Do these three things" is the numbered list of recommendations in the output template of growth-pulse, a skill in Anthropic's Small Business plugin. Each item has three parts: the action, the reason for it with the number cited, and what the action is worth.

```
### Do these three things

1. **<Action>** — <why, citing the number> · <what it's worth>
```